# Decision Guide: Where to Put a File Path in an `ant` Command

The Anthropic `ant` CLI can read local files into Claude API requests, and the correct syntax depends on the field being filled. An `@` reference, used below, is a quoted string such as `"@./prompt.txt"` that `ant` replaces with the file's contents.

**Does the flag natively take a file path?** Give it the path alone. `--file` on `ant files upload` needs no `@`.

**Is the content part of a structured flag value?** Use an `@` reference inside the value. A local PDF reaches `ant messages create` this way, in a base64 document block:

```sh
ant messages create --model claude-opus-5-6 --max-tokens 1024 \
  --message '{role: user, content: [{type: document, source: {type: base64, media_type: application/pdf, data: "@./scan.pdf"}}, {type: text, text: "Extract the text from this scanned document."}]}'
```

**Is the field normally set by a plain scalar flag?** Avoid `@path` there, since some of these flags forward the string unchanged. Two that do so are `--system` on `beta:agents` and `--content` on `beta:memory-stores:memories`. A stdin body handles it:

```sh
ant beta:agents create --name "Researcher" --model '{id: claude-sonnet-5-6}' <<'YAML'
system: "@./prompts/researcher.txt"
YAML
```

**Is the field a nullable string within an object?** For some of these, stdin is the route that fails. With `agent.system` on `ant beta:sessions create`, a stdin body sends the path itself as text. Pass the whole object through its flag:

```sh
--agent '{type: agent_with_overrides, id: ..., system: "@./prompt.txt"}'
```

The system prompt therefore goes in stdin when creating an agent, and in the `--agent` flag when overriding it for a session.